A software vendor ships an agent that completes warranty registrations on manufacturer websites. One customer uses the Claude API, another uses Google Cloud, and a third uses Microsoft Foundry hosted on Anthropic. The developer wants a single model menu for all three.

One menu works, because these platforms share a model list for the browser use tool (`browser_toolset_20260801`), which lets Claude act on webpages in a browser the application runs. The Claude API, Claude Models on Google Cloud (Anthropic managed and Google managed alike), and Microsoft Foundry (hosted on Anthropic) offer it through the Messages API on these models:

- Claude Fable 5.2, 5.1, and 5
- Claude Mythos 5.2, 5.1, and 5
- Claude Opus 5.6, 5.5, 5, and 4.8
- Claude Sonnet 5.6, 5.5, and 5
- Claude Haiku 5.5

Microsoft Foundry hosted on Azure has its own, shorter list.